`anthropics/tap/ant` is the Homebrew package name for the Anthropic CLI (`ant`) on macOS. A source install through Go is available as well, provided the Go toolchain is version 1.26.11 or newer.

```sh
# macOS with Homebrew
brew install anthropics/tap/ant

# From source (Go 1.26.11+)
go install github.com/anthropics/anthropic-cli/v2/cmd/ant@latest
```

Either route is an alternative to the `curl` install script.